**Conversation at a private university's IT office**

Priya had the Organization Admin role in the university's Claude Platform organization, and she was showing Tom how she had applied for Enterprise Frontier Safeguards (EFS), the beta program that needs Anthropic's approval.

"I opened https://portal.anthropic.com/programs/efs-application and signed in with my Console account," she said. "That's the Verification Portal. If you ever create an account there, select **Company or organization**. Then I picked the organization that applies, clicked **Start application** and followed the prompts."

Tom had heard that universities skip the financial questions.

"Public ones can," Priya answered. "A public university gives an accreditation ID and a government web page that names it, and it can skip the finance figure, the majority owner and the registration number. We're private, so we add the accreditation ID and can skip only the registration number. A public body, such as a government agency, gives the web page and can skip the finance figure, the majority owner and the registration details. A separate legal entity still gives its registration details, as does a lab, enterprise or fund that a government owns or controls."

"And if the answer isn't a plain approval?"

"Read the wording on the application's page. **Setup isn't open for this organization yet** is an approval, but that particular organization can't accept the terms, so you click **Contact support**. **Not eligible yet** means that Anthropic didn't approve the application, or that the approval ended."

"Do we just resubmit in that case?"

"Only if the page says when we can. We wait until then and click **Apply again**. If it gives no such time, the button to use is **Contact support**."